Before adding a new tool to his team's setup, a legal operations manager wants to know what comes in the package, so that he can tell each colleague which part fits their work.

The AI Governance Legal plugin in the Claude marketplace includes six listed skills:

- `ai-inventory` is an EU AI Act inventory kept per AI system.
- `aia-generation` runs an AI impact assessment (AIA).
- `cold-start-interview` learns the user's AI governance practice and writes it to a file.
- `customize` changes one part of the practice profile without repeating the interview.
- `matter-workspace` keeps one client's or engagement's context separate from the others.
- `policy-monitor` keeps the AI policy current with practice.

He can point the colleague who tracks systems to `ai-inventory` and the colleague who owns the policy document to `policy-monitor`.